Getting a whole team onto one copy of a tracker, planner or form built by Claude takes one of two routes. You can name specific colleagues by entering their email addresses, or you can open it to your entire organization and pass the link around. Either way, everyone works in the same Claude artifact, and both options start by clicking Share.